An install step is not the first move when Claude generates a Word file with JavaScript. The library is already present, so the script calls it straight away:

```js
require('docx')
```

Only a failure of this call justifies running `npm install docx`. The instruction comes from the docx skill in Anthropic's anthropics/skills repository, which states that the `docx` package on npm is preinstalled.